A small game studio keeps revising the instructions of the agent that sorts its bug reports. Mei, the lead developer, has been appending "v2" and "v3" to the agent's name to remember which revision is current.

Claude Managed Agents on Amazon Bedrock (a beta API) numbers the revisions for her. The agent object carries a `version` field, an int32 that holds the agent's current version. It starts at 1, so the response to Create Agent (`POST /anthropic/v1/agents`) shows `"version": 1` for a new agent. The number increments when an update changes the agent. Mei can leave `name` as a plain human-readable label and record `version` next to the agent's `id` in her release log.